The log-email example of the crm-autopilot skill, in Anthropic's small-business plugin, is organized as six steps. Step 1 is to identify intent, and step 2 is to gather context. Step 3 resolves the contact and the deal. Step 4 executes the write, step 5 is the approval gate, and step 6 is the report to the user. The example applies this sequence to a made-up email thread that the user wants added to an existing HubSpot deal.